A teacher-facing app asks a Claude agent to generate printable worksheets. To get them out, the developer has been telling the agent to paste each file's contents into its chat replies and scraping the text.

Claude Managed Agents offers a direct route: what the agent writes to `/mnt/session/outputs/` can be listed and downloaded as the session's files. The app should ask the agent to save the worksheets in that directory. In the C# SDK it then lists files scoped to the session:

```csharp
var files = await client.Beta.Files.List(new() { ScopeID = session.ID, Betas = ["managed-agents-2026-04-01"] });
```

The `Betas` value is required for `ScopeID`. Each listed file whose `Downloadable` is true can be fetched with `client.Files.Download(file.ID)`. Together, the listing and the downloads save the agent's `/mnt/session/outputs/` work to the app's own disk.